A jeweler dreads opening her draft posts to find green hills and clouds where a necklace should be.

The canva-creator skill, part of Anthropic's small-business plugin, has Claude look at each exported design before showing it. Claude rejects a generic landscape with clouds and green hills (Canva's default placeholder), solid gray rectangles in place of a photo, lorem-ipsum or template-default text, and a subject that doesn't match the brief, such as the wrong product or brand. All of these point to an unfilled slot or a wrong asset.

For a rejected candidate, Claude re-checks the slot in the manifest, fixes the photo's `asset.id`, then regenerates, re-exports and re-verifies only that design. Should the second attempt fail too, the jeweler chooses: skip it, swap to a simpler template for that candidate, or try once more with a different photo.